Shell commands in a brewery inventory agent's prompt refer to `/workspace/app`, but the cloned code isn't there. The session request never said where to put the repository, which is named `keg-tracker`. In Claude Managed Agents (beta), a `github_repository` resource mounts a repository into the session's cloud sandbox, and its `mount_path` field is optional. When omitted, it defaults to `/workspace/<repo-name>`, here `/workspace/keg-tracker`. The developer can change the prompt to that path or set the field. In Python, with `client`, `agent` and `environment` already created:

```python
session = client.beta.sessions.create(
    agent=agent.id,
    environment_id=environment.id,
    resources=[
        {
            "type": "github_repository",
            "url": "https://github.com/org/keg-tracker",
            "mount_path": "/workspace/app",
            "authorization_token": "ghp_your_github_token",
        },
    ],
)
```

The field is spelled `mountPath` in the Java and PHP SDKs and `MountPath` in C# and Go.